**Which SCM connector flag covers which setting in Claude Code**

Claude Code's self-hosted orchestrator (Team and Enterprise public beta) defines GitHub Enterprise Server connector options that should stay unset while the SCM connector is unavailable. The server's hostname, on port `443` unless specified, goes in `--scm-connector-host <host[:port]>`, which requires the organization's numeric connection ID in `--scm-connector-id <n>`. A provider slug matching `^[a-z0-9-]{1,32}$`, `ghe` by default, belongs to `--scm-connector-provider <slug>`. Additional PEM certificate authorities for TLS come from `--scm-connector-ca-file <path>`. Redirecting TCP without changing the Host header or TLS SNI, meant solely for end-to-end testing, is the job of `--scm-connector-host-rewrite <from>=<to_host:to_port>`.